`web_tools` settings must all be deleted from self-hosted Claude Managed Agents when an `anthropic-messages` model gateway rejects web tools. Otherwise, model calls can fail after an upgrade from release 0.16.0 or earlier. Deleting the settings affects agents in two ways. Your server refuses any agent that names a web tool and leaves that tool on. All other agents lose the web tools without an error, so nothing reports that the tools are gone.